An MCP tunnel install in Claude Enterprise that is being moved to the correct tunnel ID may hold a credential that the correct tunnel's page doesn't show. When the missing credential is the connect token, an Owner or Primary Owner supplies a new one from the correct tunnel. Timing differs for Docker Compose hosts added beyond the first one. Those hosts don't store the token during the credentials stage and do so only when a later step directs it.